**My agent stopped with `budget_reached`. I assumed another message would nudge it along, or else that the session is dead. Which is it?**

Neither. In Claude Managed Agents, `budget_reached` as the `stop_reason.type` of a `session.status_idle` event means the session hit its spend cap and paused. The state isn't terminal, yet no event you send can resume it, and that includes a new `user.message`. What resumes it is an update to the session's `budget`: change it, which usually means raising it, or remove it. So the choice belongs to your client. If you intend to update the budget, do that and the session resumes. Otherwise, break out of the stream loop and treat the session as done.